The lead of an internal IT helpdesk bot asks whether a week spent cleaning up old instructions will pay for itself. The bot runs on Claude Opus 5, but its system prompt dates from Claude Opus 4.8.

This cleanup is a prompt audit, meaning the removal of legacy patterns that were written for an older model. Anthropic measured it on 44 support tickets with deterministic grading. After the audit, the prompts cost 14% less per ticket on Claude Opus 5 than before it, and correctly resolved tickets rose from 92% to 97%. The accuracy gain has a 95% confidence interval of 3 to 8 points, so the interval excludes zero.

To check the effect locally, the lead can run a fixed set of helpdesk tickets through Claude Opus 5 under the old prompt and the audited one, then compare cost per ticket and resolution rate.